The build-connector skill in Anthropic's small-business plugin includes a discovery guide, `discovery.md`, that tells Claude where to look for a tool's scheduled export feature. It names four places: reporting settings, scheduled reports, subscriptions and automated delivery. A scheduled export is a feature that emails a report or drops a CSV on a daily, weekly or monthly timetable, and the business owner configures it in their own settings.